About one request in twenty carried 73% of Claude Haiku 5.5's token cost in Anthropic's October 2026 run of 79 Claude Managed Agents tasks. Those were the requests whose prompts went over 100,000 tokens, the point at which long context pricing applies its higher rates. They explain why moving the tasks from Claude Haiku 4.5 to Claude Haiku 5.5 saved about 75%, even though token prices between the two models fell by as much as 90%. Each request was priced individually at list prices, with session runtime left out.